**Code Review timing options**

Code Review, Anthropic's hosted pull request reviewer on Team and Enterprise plans, offers three choices for when it runs. It can review once, at the moment a PR opens. It can review on every push to the PR. Or it can wait and run only when someone posts this comment:

```
@claude review
```

The Owner of the Claude organization picks the timing during setup, along with the repositories that the Claude GitHub app watches.